When a Zoom Video SDK bot runs on a headless Linux machine that has no soundcard, the recommended approach is to use a virtual audio speaker or mic in the bot's own code. The alternative is to add the `pulseaudio` package to the system:

```bash
sudo apt install -y pulseaudio
```

Both options, and the preference for virtual audio in code, come from the prerequisites in the `video-sdk/linux` skill of the Zoom plugin for Claude.